Java LSP (Eclipse JDT.LS) is a Claude Code plugin whose features extend to refactoring, meaning the restructuring of existing code. Its Claude marketplace listing names four refactoring capabilities: import organization, code actions, quick fixes, and source refactoring. They come by way of the Eclipse JDT Language Server, the Java language server that the plugin integrates with Claude Code.